**Q: I wanted to cut Claude's reasoning short, so I told it to write "DONE THINKING" and put that phrase in `stop_sequences`. The response just keeps going. Is this a bug?**

It's the defined behavior. The Claude API matches `stop_sequences` only outside thinking. When Claude writes one of your strings while it thinks, the match is never made and the response continues. The same string ends the response only if it appears outside thinking.

That makes a stop sequence the wrong tool for limiting reasoning. To reduce how much work Claude does, lower `output_config.effort`, which scales down the whole response, thinking included. For a hard limit on output, set `max_tokens`, which covers thinking and text together.